A 1200 by 1200 canvas is the starting surface shown for Claude's generative sketches. It is created in the p5.js `setup()` function, where the system is also initialized:

```javascript
function setup() {
  createCanvas(1200, 1200);
  // Initialize your system
}
```

The generative algorithm itself goes in a second function, `draw()`, and may either be animated or stay static by way of `noLoop`. This standard p5.js structure is the canvas setup given by the algorithmic-art skill in Anthropic's anthropics/skills GitHub repository.